The Claude for Nonprofits Enterprise plan is Anthropic's nonprofit plan for organizations operating at scale. It includes everything in the Claude for Nonprofits Team plan and adds more usage, although usage limits still apply. Its other additions are an enhanced context window, the Compliance API for observability and monitoring, System for Cross-domain Identity Management (SCIM), and custom data retention controls.